Setup token installs are the ones to choose for a Claude Enterprise MCP tunnel unless one of these exceptions applies:

- The deployment can't be given a setup token or access to `api.anthropic.com`.
- The key of the certificate authority (CA) must stay out of the deployment.
- You deploy with `kubectl apply` or Kustomize.
- Several clusters are to share one CA.

Any of the four points to your own certificates, and the second and third require your own server certificate specifically.